A backend developer built a weekend prototype that pastes the company's listing policy into a prompt, adds a seller's listing and asks Claude to approve or reject it. The demo went well, and her manager wants to send all live traffic through it.

The Claude Cookbook guide "Content policy enforcement with Claude" warns that this design works in a demo and causes problems at production volume. It names three: the same content can get different verdicts on different runs, rejections are explained by whatever prose the model generated, and a policy change is an unreviewable prompt edit.

The guide's Python notebook restructures the job. Claude compiles the policy into JSON rules once per policy change and extracts typed fields once per piece of content. A rule engine that never calls a model then decides the verdict, so the same inputs produce the same decision.